**A transcript store that saves only user and assistant turns**

Saving just two roles drops anything else that was sent in `messages`. When such a conversation is reloaded on a preserved-thinking Claude model (Opus 5.5 or Sonnet 5.5, for instance), the Claude API sees a different history from the one recorded in each later `thinking` block's `signature`, and the reasoning is dropped or the request fails. The same gap can appear in the transcript of a sub-agent. What went missing are the mid-conversation `role: "system"` messages, which have to be saved alongside the other turns and sent again each time.